**Q: Hi! I built my own SDK MCP server with the Claude Agent SDK for TypeScript and called it `claude-in-chrome`. It works on my personal setup, but at my company it never connects. Any idea why?**

The name is the likely cause. Version 0.3.321 of the Claude Agent SDK for TypeScript changed how an SDK MCP server named `claude-in-chrome` is treated: it follows the organization's Claude in Chrome policy. Where that policy denies Claude in Chrome, the server is not connected.

Being defined in your own application code does not exempt the server, because the rule applies to an SDK MCP server with that exact name. Ask your administrator whether your organization's policy denies Claude in Chrome. If it does, the missing connection is the intended result on 0.3.321 and later.